**`client.beta.organization.service_accounts.workspaces` (Anthropic Python SDK, beta)**

This beta resource manages the workspaces of one service account and has three methods. `list` sends GET /v1/organizations/service_accounts/{service_account_id}/workspaces and returns `SyncPageCursor[BetaServiceAccountWorkspaceMember]`. `add` sends POST to the same path and returns a `BetaServiceAccountWorkspaceMember`. `remove` sends DELETE /v1/organizations/service_accounts/{service_account_id}/workspaces/{workspace_id} and returns `WorkspaceRemoveResponse`. Below, `client` is an SDK client and `params` holds the request parameters.

```python
sa_workspaces = client.beta.organization.service_accounts.workspaces
sa_workspaces.list(service_account_id)
sa_workspaces.add(service_account_id, **params)
sa_workspaces.remove(workspace_id, service_account_id=service_account_id)
```